# Code review: a new MCP elicitation field written with `enumNames`

A pull request for a Model Context Protocol (MCP) server adds an elicitation field, that is, a question whose answer the user picks from a list:

```json
{
  "type": "string",
  "title": "Priority",
  "enum": ["p0", "p1", "p2"],
  "enumNames": ["Urgent", "High", "Normal"]
}
```

**Comment 1: this is the legacy shape.** A `"string"` schema with an `enum` array and an optional `enumNames` array of titles is what MCP proposal SEP-1330 (created 2025-08-11) calls `LegacyEnumSchema`. The `enumNames` property is non-standard. SEP-1330 kept it supported for the time being, but the interface's doc comment says it will be removed in a future version and recommends `TitledSingleSelectEnumSchema`.

**Comment 2: titles are justified here.** SEP-1330 separates untitled enums from titled ones. Untitled enums suit values that people can read as they are, and titled enums suit values that are not optimal for display. Codes like `p0` belong to the second group. Had the values been "Urgent", "High" and "Normal" themselves, a plain `enum` with no titles would have been enough.

**Comment 3: how to add the titles.** The standards-compliant approach swaps the `enum` array for a `oneOf` array whose objects each carry `const` and `title`:

```json
{
  "type": "string",
  "title": "Priority",
  "oneOf": [
    { "const": "p0", "title": "Urgent" },
    { "const": "p1", "title": "High" },
    { "const": "p2", "title": "Normal" }
  ]
}
```

**Comment 4: check before merging.** SEP-1330 is a historical record, so verify this shape against the current MCP specification and its changelog.